**Q: Am I right that max effort on Opus 4.7 is something to save for special cases rather than leave on all the time?**

Yes. Anthropic's April 16, 2026 guidance for Claude Code says to use the `max` effort level deliberately. At `max`, Claude Opus 4.7 squeezes out additional performance on genuinely hard problems, but Anthropic warns that the level shows diminishing returns and is more prone to overthinking. The cases it names for `max` are tasks like testing the model's maximum ceiling in evals, and uses that are extremely intelligence-sensitive and not cost-sensitive. For most coding and agentic uses, Anthropic recommends `xhigh`, the default level, which sits between `high` and `max`.